An idle timeout or tool-call limit can have no effect on a self-hosted Claude Managed Agents (beta) worker if it is passed to the wrong `ant` CLI command. In a setup where the poller calls a script per work item, those settings belong on the `ant beta:worker run` command launched by the script. The reason is that `ant beta:worker poll` disregards `--max-idle` and `--max-concurrent-calls` whenever `--on-work` is used.

```bash
# --max-idle is ignored here
ant beta:worker poll --on-work ./handle-work.sh --max-idle 0

# It takes effect here, in the command the script starts
ant beta:worker run --max-idle 0
```